**Design note: incremental sync of Claude Academy enrollments**

*Context.* Our Claude Enterprise organization, which does not have HIPAA readiness enabled, copies Claude Academy enrollments (one member's record in one course) from the Admin API into an internal table. After the first full read, each run should fetch only what changed.

*Approach.* We store the largest `updated_at` value seen so far and pass it as `updated_at_gte` on the next run, using the Python SDK:

```python
client = anthropic.Anthropic()

last_updated_at = "2026-10-08T18:04:10.250000Z"

enrollments = client.organization.academy.enrollments.list(
    updated_at_gte=last_updated_at,
    order_by="updated_at",
    order="asc",
    limit=1000,
)
```

*Keying.* Rows are keyed on the enrollment's `id`, a value like `acen_01HXYZABCDEFGH`. An enrollment retains its `id` through changes, so an incoming record replaces the stored row with the same key. This also absorbs duplicates, which matter because the filter can hand back enrollments that did not change.

*Stored columns.* Each item in the response's `data` array has `type` (`academy_enrollment`), `id`, `actor`, `course_id` (such as `acco_tk9do23ky8ac`), `course_title`, `status`, `created_at`, `updated_at` and `badge_issued_at`. The response also carries `next_page`. For an unfiltered listing, an empty `data` means no enrollments count toward the organization.

*Known gaps.* The filter gives no signal when an enrollment drops off the list, for example because a member left the organization or deleted their Claude Academy data. It may also skip an enrollment whose member rejoined, or one where only the email address or course title is different. Our table can therefore drift in those cases.